**Someone starts sharing. How do I subscribe to it? Zoom Video SDK, Windows.**

Handle `onUserShareStatusChanged` in your `IZoomVideoSDKDelegate`. It fires when share status changes, and the Zoom plugin's Windows delegate reference says to use its `shareAction` argument, an `IZoomVideoSDKShareAction*`, to subscribe.

```cpp
void onUserShareStatusChanged(IZoomVideoSDKShareHelper* helper,
                              IZoomVideoSDKUser* user,
                              IZoomVideoSDKShareAction* shareAction) override {
    // Called when share status changes - use shareAction to subscribe
}
```

Four related callbacks cover the rest of the share flow. `onShareContentChanged` fires when the type of shared content changes, `onShareContentSizeChanged` when the share size changes, `onFailedToStartShare` when a share fails to start, and `onShareCanvasSubscribeFail` when a share subscription fails.